`models[]`, `service_tiers[]` and `context_window[]` are filters on `/v1/organizations/usage_report/messages`, the usage endpoint of Claude Platform's legacy Usage and Cost API for Claude Console organizations. They are bracketed query parameters, and one request can combine them. The query below returns hourly usage filtered by model, service tier and context window together:

```text
models[]=claude-opus-5-6&service_tiers[]=batch&context_window[]=0-200k&bucket_width=1h
```